**Design note: what an eval runner must emit for the claude-api report builders**

In the claude-api skill's build-eval workflow, the runner is the script that sends each input through the app and records the results. The two report builders, the full `build-report.mjs` and the lite `build-report-lite.mjs`, can show only what the runner writes, so each output has a visible failure mode.

**Grades.** The `grade` output must be a dict of the form `{metric_id: number}`. In the full viewer's Eval table, any other form appears as dashes, where each declared metric column should hold a number for passing and failing cases alike. The lite report shows the fault as a blank per-variant column. A blank lite column has a second possible cause: every rep (repeated run) had a non-ok `status`. The lite report's other check is the header's variant and case counts.

**Performance fields.** The full viewer's perf columns should carry non-trivial values. One that reads `$0.000` or `0` all the way down means the runner never emitted that field.

**Traces.** The runner's trace writer records each conversation. In the right format, the full viewer's Transcripts tab draws the system prompt as a collapsible card, user and assistant turns as distinct bubbles, and tool calls and results as cards of their own. The wrong format yields one giant blob, missing turns, or `{"type": "tool_use", ...}` printed literally.

While a trace writer is being corrected, the trace lint can run without rendering anything:

```
build-report.mjs <flow> --check
```